**Does Claude Opus 5.6 have a data retention rule? I keep seeing it called a "Covered Model".**

Yes. Claude Opus 5.6 is a Covered Model, and it requires 30-day data retention. The exception is an organization that's eligible to use the model with zero data retention, abbreviated ZDR. On the Claude API, a request that falls short of the requirement comes back with a 400 error.

This is a breaking change when you migrate from models such as Claude Opus 5.5, Claude Opus 5, or Claude Sonnet 5.6, which aren't Covered Models. A request that succeeds on one of them can fail after you change only the model ID to `claude-opus-5-6`. Check your organization's retention arrangement before you switch.